**A parser that breaks on missing fields and empty team names**

Ivan's import script for Claude artifact statistics crashed twice this week. Once it looked for a user field that was absent, and once it used a team's name as a database key and received null.

In responses from the Claude API's Get Artifact Activity endpoint (`GET /v1/organizations/analytics/artifacts`), the fields `product`, `user_id` and `rbac_group_id` are present only when the request grouped by that dimension through `group_by[]`. To get `user_id`, Ivan must send `group_by[]=user_id`. The display name `rbac_group_name` accompanies `rbac_group_id` (the role-based access control group's tagged `rbac_group_...` identifier) when name resolution is available. It is null if the group has been deleted or its name could not be resolved. The stable key is `rbac_group_id`, so his table should be keyed on it, with the name stored as an optional label.